Samir's outbound proxy is fussy about unexpected headers, so he tried to drop the timeout header from a Claude request. He typed the name with capital letters, `X-Stainless-Timeout`, and on `0.x` of the Anthropic Python SDK the request still went out with `x-stainless-timeout`.

The tool he used was correct: `omit`, imported from `anthropic`, is the value that marks a header for removal. Version 1 of the SDK matches header names case-insensitively wherever it merges headers, and `omit` now removes a header regardless of casing:

```python
from anthropic import Anthropic, omit

client = Anthropic()
client.messages.create(..., extra_headers={"X-Stainless-Timeout": omit})
```

On version 1 this request sends no `x-stainless-timeout` header, whereas earlier versions still sent it. Samir can leave the capitalisation as he wrote it and upgrade with `pip install --upgrade "anthropic>=1,<2"`.